**Q: Our job runner picks one of several Claude API keys at runtime and hands it to my Python function. Is there a constructor argument for that, or must it go through an env var?**

There is one: `api_key`. The Anthropic Python SDK accepts an explicit key when you build the client.

```python
import anthropic

client = anthropic.Anthropic(api_key="your-api-key")
```

Your case fits its purpose, since the argument is meant only for situations where a specific key must be injected. Pass the value that the runner gives you in place of the placeholder string, and don't hardcode a real key. Everywhere else, prefer plain `anthropic.Anthropic()`, which resolves credentials from `ANTHROPIC_API_KEY`, `ANTHROPIC_AUTH_TOKEN` or an `ant auth login` profile.